**Decision guide: does a stored floor layout fit the claude-for-manufacturing contract?**

Anyone inspecting a plant profile in Anthropic's claude-for-manufacturing plugin can test a floor layout, the stored record of where machines sit on a site's floor plan, against these questions.

**Is it in the right place?** Look in the `## Plant context` block for a heading of the form `### Floor layout - <site>`. There should be one per site, positioned after the profile's other sections.

**Does it contain a rate value or an email address?** It should contain neither. Their absence is the reason the plant setup page accepts the layout.

**Are all seven header lines present?** The required lines are `Layout version`, `Contract version`, `Drawing`, `Aspect`, `Read`, `Zones` and `Confirmed by`.

**What does the `Read` line say?** The permitted values are `clean`, `partial` and `poor`, but a `poor` read of the drawing is never saved, so a stored layout should show one of the first two.

**Have the labels been tidied?** They should not be. In the machine table, `Label` reproduces the drawing's text verbatim. The one addition is a `?` appended when the row's read mark is `unsure`.

**Do the asset columns match the data?** `Asset` holds the asset key exactly as the data has it, or `-` for an unmapped shape. `Asset name` holds the asset's own spelling in the data. A difference between `Label` and `Asset name`, such as `Puma 7` and `Doosan Puma 7`, is intended, since it keeps both spellings visible.

**Does each row's `Zone` exist?** The value must be a zone named in the `Zones` header line.